To bring Zoom Contact Center onto an external website, a developer can follow the `zoomCampaignSdk` pattern, which means using the Campaign SDK and web scripts, or can follow the video client initialization pattern. The partner-built Zoom plugin for Claude, in Anthropic's knowledge-work-plugins GitHub repository, records both in its contact-center/web skill. There they are grouped under the mode named "External website embed."